**Q: How does Anthropic get Claude Tag to hold back at the right moments? Is there some standard it's measured against?**

There is a rubric. Claude Tag is the product that adds Claude to a Slack channel, and Anthropic said on August 13, 2026 that it grades Claude's channel-by-channel choices against a rubric, meaning a set of grading criteria. The rubric is based on principles like how useful the comment is, how confident Claude is in the response, and whether there is a person better suited to respond. Anthropic offered those three as examples of the principles involved. The purpose of the grading is to have Claude Tag speak up only when it is useful.